# Worked Example: From a Chat to a Claude Cowork Deck

This example follows cases Anthropic used on August 25, 2026 to explain the memory that Claude chat and Claude Cowork share. Cowork is where a user hands Claude a task to carry out.

**The chat.** A user explains to Claude, one time, how their team defines its metrics.

**The task.** Later the user asks Cowork for a quarterly business review deck. When Cowork runs a task in the cloud, what Claude remembers from the user's chats is available to it. The deck uses the team's definitions with no rebriefing, and so does every quarterly business review deck Cowork builds afterward.

**The return trip.** What comes up in Cowork carries back to chat. According to Anthropic, this exchange leads to less re-explaining and more picking up where the user left off.

**The correction.** Suppose the user finds that Claude has remembered the company's old name. Everything Claude remembers is kept as a list of files under Topics in Memory settings, and each file can be read, edited or deleted. The files are short. The user corrects the name in one file, and every conversation from then on has it right.

Anthropic gave a second case of the same pattern. A user brainstorms a conference agenda in chat, and when Cowork builds the budget and logistics doc, it knows the headcount, the city and the speakers.